Validation utilities such as `validate-agent.sh` and `validate-hook-schema.sh` are run for the developer during one guided workflow for creating Claude Code plugins. In the same workflow, agent-creator handles AI-assisted agent generation, relevant skills load automatically, clarifying questions come up at every phase, and the developer is led through testing and verification. These features belong to `/plugin-dev:create-plugin`, the command in Anthropic's plugin-dev toolkit from the `claude-plugins-official` repository.